**Hooks and skills: what triggers each in Claude Code**

Hooks in Claude Code are event-driven. They fire when an event occurs, such as a file save or a tool call. Skills, which supply task-specific instructions on demand, are request-driven: they activate based on what the user is asking. The two features therefore differ in their trigger, an event for a hook and the content of a request for a skill.